A help-desk technician, Luis, supports staff on three operating systems. His old notes point to the folder of the regular Claude app, and a user's company chats and settings are not there.

The company runs Claude Desktop on third-party (3P), which keeps its application data in directories of its own, separate from those of standard Claude Desktop:

| Platform | Application data |
| - | - |
| macOS | `~/Library/Application Support/Claude-3p/` |
| Windows | `%LOCALAPPDATA%\Claude-3p\` |
| Linux | `~/.config/Claude-3p/` |

Luis should update his notes with these paths and keep two exceptions in mind. A few locations in the user's home directory are outside these directories, and standard Claude Desktop uses them too. On Windows, a user's data can also be in other locations, such as folders under `%LOCALAPPDATA%\Packages\Claude_pzs8sxrjxfjjc\LocalCache\` when the app came from the MSIX installer.